Skipping the finance figure and majority owner is allowed for public bodies and public universities, which each supply a government web page naming them. Registration differs: a public body can omit the details entirely, while universities of either kind can omit the number and must add an accreditation ID. Registration details remain required from a separate legal entity and from a lab, enterprise or fund that a government owns or controls. These rules apply when a Claude customer seeks zero data retention or Enterprise Frontier Safeguards (beta) from a vendor's link in Anthropic's Verification Portal.